# Questions and answers: stopping work on Docker Compose before upgrading self-hosted Claude Managed Agents

**When does the maintenance window begin?**
For an upgrade to 0.20.0, it begins when you stop running work. Sandboxes go down first, with the server still running, because otherwise they lose memory store files that they haven't saved yet.

**Why clear environment variables first?**
Compose forwards `ANTHROPIC_BASE_URL`, `ANTHROPIC_API_KEY`, and `ANTHROPIC_AUTH_TOKEN` from your terminal to the server, which then makes model calls with them. Clear them in the terminal that runs Compose commands:

```bash
unset ANTHROPIC_BASE_URL ANTHROPIC_API_KEY ANTHROPIC_AUTH_TOKEN
```

**What if the stack has extra files or its own project name?**
Put all the files in `COMPOSE_FILE`, counting `docker-compose.yml` and any `docker-compose.override.yml`. An example is `export COMPOSE_FILE=docker-compose.yml:docker-compose.egress.yml`. Export a custom project name as `COMPOSE_PROJECT_NAME`.

**How can I tell that sessions are done?**
After clients stop sending messages, open a second terminal that points to your server and run `ant beta:sessions list --status running` until no session is running. Interrupt the agent if one doesn't finish.

**What about workers outside the stack?**
Each of their sessions needs a graceful stop. Your own server receives those requests, not `api.anthropic.com`. Wait until no work item has the state `stopping`.

**Can I stop sandboxes right away after that?**
No. Idle sandboxes need time to save memory store files, so wait 1 minute beyond `CMA_SANDBOX_MAX_IDLE` from the old `.env`, which makes 2 minutes by default. Then run `docker compose stop sandbox` in the old Compose directory, with `cma-egress` added if you use the egress gateway.

**Should the other services stop too?**
Leave them running. The backup depends on the stack's database.